Looking up users, teams, projects and region from Claude is handled by six tools in the Adobe Workfront plugin. For users there are `approvals_get_current_user` and `approvals_find_user_by_name`, and for teams there is `approvals_find_team_by_name`. Projects are covered by `approvals_find_project_by_name` and `approvals_get_projects_by_owner`. The remaining tool, `approvals_get_adobe_region`, is the one named for the Adobe region.